**CS1024 after adding `#:package Anthropic@*` to Program.cs**

*I put `#!/usr/bin/env dotnet` and `#:package Anthropic@*` at the top of my `Program.cs` to pull in the Anthropic C# SDK. I thought that was how you declare packages now, but the build says `CS1024: Preprocessor directive expected`. What's wrong?*

Delete both lines. The shebang and the `#:package` directive are .NET file-based-app syntax, and either one fails with `CS1024: Preprocessor directive expected` when the file is compiled through an existing `.csproj`.

In a standard project, the package reference comes from a command instead:

```bash
dotnet add package Anthropic
```

With that reference in place, begin `Program.cs` directly with its `using` statements, such as `using Anthropic;`, and follow them with the top-level statements that call the Claude API.